**The Time and Replay checks**

The Time check in Enterprise Managed Auth for Claude connectors (Team and Enterprise plans) requires that the identity assertion's `exp` hasn't passed and its `iat` isn't in the future. The authorization server allows clock skew of 60 seconds at most. The Replay check concerns the signed JWT's `jti` claim: the server accepts a given `jti` from an issuer a single time and remembers it until `exp` plus the clock skew. A request is rejected when `jti` is missing or the server can't check it.